Up to $20,000 in API credits, covering a period of 6 months, is what a researcher can plan around if an application for Anthropic's free scientific research support succeeds. The credits are added to the applicant's account and are meant for calling standard Claude models through the API. That ceiling and that time window define the award made under the AI for Science Program.